Building a link from the pattern of newer Sonnet cards, with `sonnet` first and the version second, gives the wrong order for Claude Sonnet 3.7. For this model the version number precedes the family name: https://www.anthropic.com/claude-3-7-sonnet-system-card. That page holds performance and safety details for the model, and the Claude Platform documentation lists it as the Claude Sonnet 3.7 System Card.